**Question:** My boss wants Claude working on slide decks and Word reports. Were there ready-made Agent Skills for office formats when the feature came out, or just spreadsheets?

**Answer:** Both of your formats were covered from the start. When Agent Skills launched in beta (`skills-2025-10-02`) on October 16, 2025, the release included Anthropic-managed Skills, which are prebuilt folders of instructions, scripts and resources that Claude loads dynamically. They handled four file types:

- PowerPoint (.pptx)
- Excel (.xlsx)
- Word (.docx)
- PDF

The PowerPoint Skill corresponds to the decks and the Word Skill to the reports. Like all Skills in that release, these prebuilt ones required the code execution tool to be enabled.